**Q: I want Claude to be able to use any of my connected services right away, with no lookup step first. Can I do that, and what's the catch?**

Set the conversation's Tool access mode to **Always available**. In that mode, Claude loads all of your connectors (your connected services) at the start of the conversation, so it can use any of them immediately without extra steps. The catch is space: every connector takes up room in the conversation, and loading them all at once uses more of that room upfront. That's why Always available is best suited to fewer than 10 connectors that you use constantly.